A Google Workspace admin testing Claude in a slide deck sees Google ask for broad spreadsheet access and the right to run code unattended. He expected only a side panel.

Google may ask users of Claude for Google Workspace (beta) for permissions for two features, even if they don't have those features. The first is native Google charts in Slides, whose permission is to read, change and delete any spreadsheet the user can open, and create new ones. The second is auto-open in Docs and Sheets, whose permission is to create triggers, which run code without the user starting it. These come in addition to the two permissions Claude needs for showing the sidebar and editing the open file. He should treat a permission granted in one app as granted in Docs, Sheets, and Slides together.